`waitingFor` is a field that Claude Code 2.1.162 added to the output of this command:

```
claude agents --json
```

It shows what a waiting session is blocked on, for example a permission prompt. One release earlier, version 2.1.161 had changed the rows in `claude agents` to show `done/total` before the detail when work is fanned out, and had made peek show the longest-running item.